The producer at a small studio is planning the next milestone for a side-scrolling co-op game made in Unity. His task list includes menus, tile-based levels, a shop where players buy items, translations into other languages, online play, and custom visual effects. Before his programmers rely on Claude Code, he wants to know which of these topics Unity's tooling for it addresses.

Unity's official plugin for Claude Code ships curated skills, and their stated coverage can be checked against his list. For menus, the skills cover UI, both uGUI and UI Toolkit. For the levels, they cover 2D and tilemaps. The shop corresponds to in-app purchases, the translations to localization, and online play to multiplayer. For the visual effects work, the skills cover Shader Graph. In all, the Unity plugin names six topics: UI, 2D and tilemaps, in-app purchases, localization, multiplayer, and Shader Graph.